**Q: I'm new to the Claude for Financial Advisors plugin and haven't run a rebalance yet. What does the draft plan actually look like when it comes back?**

The portfolio-rebalance-review skill lays out the draft rebalance plan as a table with this header:

```
| Account | Trade | Security | Shares/$ | What it addresses | Est. Tax Impact |
|---|---|---|---|---|---|
```

The `Trade` column reads Buy or Sell. The `What it addresses` column says what the trade changes, for example "brings Fixed Income back inside its band", and it never says why the trade should be made. The skill also tells Claude to include totals for estimated realized gains/losses, transaction costs, and drift before and after the trades.